**Q: Did Hebbia credit Claude Fable 5's results to pretty basic abilities rather than anything exotic?**

Yes. Divya Mehta, founding product manager at the finance AI company Hebbia, explained Claude Fable 5's gains on Hebbia's tests this way: "It comes down to two seemingly fundamental qualities: the ability to find the right information from a dense data set, and then synthesize it correctly." She added, "These seem like fundamental model capabilities, but they have massive impact when we think about finance and research workflows." Her comments appeared in a July 13, 2026 claude.com article on Hebbia, whose customers make decisions from analyses covering thousands of dense documents.